# Anatomy of one Tunnels API request, line by line

The request below registers a CA certificate on an MCP tunnel on Claude Platform, where MCP tunnels are in research preview. Only the request line and the required headers are shown, and the body is left out.

```http
POST /v1/tunnels/{tunnel_id}/certificates
Authorization: Bearer <token>
anthropic-version: 2026-10-21
anthropic-beta: mcp-tunnels-2026-06-22
```

**The request line.** This endpoint takes a single PEM-encoded certificate of up to 8 kB. A tunnel has room for two active CA certificates at once, so a replacement can be active alongside the current one for zero-downtime rotation.

**`Authorization`.** The `<token>` placeholder stands for an access token exchanged through Workload Identity Federation (WIF), with the scope `workspace:manage_tunnels`. An Admin API key is not an alternative, here or on any other MCP tunnels endpoint.

**`anthropic-version` and `anthropic-beta`.** Both are required on every call to the `/v1/tunnels` API, with the values `2026-10-21` and `mcp-tunnels-2026-06-22`.

**The certificate being uploaded.** When it comes from your own PKI, it needs three extensions among its other requirements:

- `BasicConstraints` with `CA:TRUE`, marked critical.
- `KeyUsage` that includes `keyCertSign`.
- `SubjectKeyIdentifier`, which the `AuthorityKeyIdentifier` of the proxy's server certificate has to match.

**Where this request applies.** The token and the headers belong to Claude Platform. A tunnel in Claude Enterprise has its own tunnel credentials, so this header block should not be copied into an Enterprise setup.